**Why does the privacy-legal interview start by asking what my company does? And do I need to write an essay?**

No essay is needed. Part 1 of the cold-start interview in the privacy-legal plugin (Anthropic's claude-for-legal repository), titled "What kind of privacy shop is this?" and budgeted at 2-3 minutes, opens with that question. The skill calls it "the single most important context" because a SaaS vendor's playbook, a hardware distributor's playbook and a services firm's playbook are completely different.

You can paste a link to your company website, your "about" page, your Wikipedia article or your latest 10-K, and the skill has Claude extract what it needs. Alternatively, give one sentence covering what you sell, to whom, and how: direct sales, channel, marketplace or subscription.